Roots is a Model Context Protocol (MCP) feature that specification revision 2026-07-28 deprecated. It keeps working during the deprecation window, but new implementations should not add support for it. The revision suggested replacing Roots by passing directories or files through one of three other channels: tool parameters, resource URIs, or server configuration. An implementation that relied on Roots was pointed toward those options as its migration path.